`ModelHint` is a Model Context Protocol type that a server uses to steer the client's model selection during sampling. It declares a single field, the optional string `name`, which hints at a model name. Keys beyond `name` are currently left unspecified by the spec, and the client interprets them. MCP version 2026-07-28 deprecates the type (SEP-2577).

```ts
interface ModelHint {
  name?: string;
}
```